Some parts of leading an engineering organization still require human judgment, accountability, trust, and authentic communication. How a leader can apply AI in practical ways without giving those parts up, and without handing off the human work of leadership, is a stated subject of the Oct 8, 2026 claude.com webinar featuring Sudheer Anne of Stripe, titled "AI as an Engineering Leadership Multiplier."